A university lab keeps its data-collection server in a shared folder that has never been under version control. A second project lives in a version control system other than Git. Research programmer Yuki wants to look for vulnerabilities in both and get fixes where possible.

The Claude Security plugin for Claude Code can scan both projects. A full scan works in any directory, with or without version control, so Yuki starts Claude Code in either folder, runs `/claude-security`, and picks **Scan codebase**.

Two jobs are limited, though. Change scans, which cover only a branch's diff, a pull request's diff, or a single commit, require Git. So does turning findings into patches with **Suggest patches**. Neither job supports other version control systems, so Yuki gets a report for both projects as they stand, but change scans and patches need the code in Git.